**Python call to scrub an old memory version in Claude Managed Agents?**

It's `redact`, on `memory_versions`. Give it the version's ID as the first argument and the ID of the memory store that owns it as `memory_store_id`:

```python
client.beta.memory_stores.memory_versions.redact(
    version_id,
    memory_store_id=store.id,
)
```

Memory stores are in beta, and a memory version (ID format `memver_...`) is the immutable record created by each change to a memory. Versions belong to the store rather than to the individual memory, and the call takes no memory ID. Redacting removes the version's content and keeps the audit record of who acted and when. You can find `version_id` with `client.beta.memory_stores.memory_versions.list()`. The target can't be the current head of a live memory.